**Adding instructions without losing the default prompt**

To add extra instructions on top of the default prompt in Claude Code Action, v0.x workflows used `custom_instructions`, an input that v1.0 deprecates. Picking the right flag matters when migrating, because `--system-prompt` would replace the default prompt entirely rather than add to it. The flag that keeps the v0 appending behavior is `--append-system-prompt`, written within `claude_args`:

```yaml
- uses: anthropics/claude-code-action@v1
  with:
    anthropic_api_key: ${{ secrets.ANTHROPIC_API_KEY }}
    claude_args: |
      --append-system-prompt "Follow our coding standards"
```